**Changing an end customer's user profile**

The 30-day limit governs how often you may change an end customer's user profile when you offer Enterprise Frontier Safeguards (EFS) on Claude. An end customer is one of your own customers. The baseline is that the user profile shouldn't change at all. When a change is needed, don't make more than one in any 30-day period. A profile changed on June 1, for example, shouldn't be changed again on June 20.